# The three Cost Basis Reports in TRES Finance

Cost basis is what an asset cost to acquire. The report catalog of the tres-report-advisor skill, part of the TRES Finance plugin for Claude Code, lists three reports in the Cost Basis Reports category. They view cost basis by acquisition, by tax lot and by period. In column names, (T) marks token units and ($) marks fiat value.

**Acquisitions.** Cost Basis Inventory (`COST_BASIS_INVENTORY`) works at the sub-transaction level and shows how each acquisition builds the cost basis stack. Its single raw_data tab has 11 columns, among them TX Hash, Sub TX Index, Acquisition Date, Quantity, Unit Cost, Total Cost, Is Taxable and Is Internal Transfer. It serves to confirm that every acquisition is tracked, to audit the pairing of internal transfers, and to follow non-taxable inflows.

**Lots.** Cost Basis Stack Per Wallet (`COST_BASIS_STACK_PER_ACCOUNT`) has one raw_data tab of 22 columns, including Purchase Date, Purchase Price ($), Remaining Quantity (T), Original Quantity (T), Unrealized Gain ($), Impairment ($), Fair Value ($) and Cost Basis Method. What it lists are individual tax lots, not the current wallet balance. Quantities may therefore differ from the Assets UI, and the catalog says that is expected.

**Periods.** Cost Basis Roll Forward (`COST_BASIS_ROLL_FORWARD`) bridges opening cost basis to closing cost basis across three tabs: Summary, Inventory Reconciliation and raw_data (29 columns). It carries Open/Close Cost Basis ($), Open/Close Inventory (T), Acquisitions, Disposals and Fees (each T/$), Realized Gains ($), Unrealized Gains ($) and Check columns. The catalog calls it "the auditor-ready cost basis reconciliation report" and assigns it to period-end cost basis close, reconciling realized gains to P&L, auditor deliverables and unrealized gains tracking. Asset Roll Forward is its quantity-only version.